An application security lead expects attackers to start using capable AI models and wants to know how another vendor is getting ready. At JetBrains, security is one of the biggest uses of Claude Fable 5, CTO Vladislav Tankov told Anthropic in August 2026. The company runs white-box testing, with access to the code, against its own products to find vulnerabilities. Its security team is also preparing for people outside the company running Claude Fable 5 or similar-class models to probe all JetBrains products. Tankov said being prepared is important because JetBrains serves large enterprises in regulated industries. On whether the model gets in the way, he said Claude Fable 5 supports the work rather than blocking it.